A junior analyst in a hospital supply company has just been given an agent with the Rill plugin from the Claude marketplace, and she worries that she must memorize commands before it becomes useful. She does not. The plugin's skills load automatically when she works on Rill project files, the YAML and SQL resources from which a Rill business intelligence project is built. They can also be invoked directly with prompts, so she has two routes: work on the files, or state the task in ordinary words. The listing offers "Build a canvas dashboard summarizing sales by region" as one such prompt. The separate MCP integration, used for live project status, SQL queries and data profiling, requires a running Rill Developer server on localhost:9009.